**`staleAllow` (srt Windows profile grant)**

`staleAllow` is a category in the report of the Windows (alpha) profile read grant of Anthropic Sandbox Runtime (srt). It marks a path that was granted by an earlier run, is no longer part of the grant, and still carries that run's allow because the entry could not be removed. The path remains readable through that entry. It is not on the exclusion list, and the warning for it is `profile_stale_allow`.